Searching the Anthropic Python SDK for the method behind an old spending report turns up nothing, and the developer of a resume-review service fears the report has been retired. His predecessor's script requests these two paths directly:

```
GET /v1/organizations/usage_report/messages
GET /v1/organizations/cost_report
```

They haven't been retired. These are the Admin API's older usage and cost reports, classed as legacy but still supported. They are not in the SDKs, so raw HTTP against `https://api.anthropic.com` is the way to call them, and the existing script can continue as written.

If he prefers SDK calls, the Usage and Cost Analytics API is the one exposed there, as `client.beta.organization.analytics.usage` and `client.beta.organization.analytics.cost` in current releases. It serves Claude Console and Claude Enterprise organizations alike, and it is a separate API from the Claude Enterprise Analytics API that shares the `.analytics` accessor.